**`wheelScrollAccelerationEnabled`**

`wheelScrollAccelerationEnabled` is the Claude Code setting that restores scroll acceleration in fullscreen when set to `true`. Claude Code 2.1.352 (December 17, 2026) changed fullscreen scroll acceleration to be off by default in three terminals: Terminal.app, Ghostty and Rex. Users of those terminals set it to get acceleration back.

```json
"wheelScrollAccelerationEnabled": true
```